Someone who manages membership for a Claude Team or Enterprise organization but cannot get into billing is running into a role boundary. Access to Organization settings > Billing belongs to two roles only, Owner and Primary Owner. Handling members requires less: the Organization Admin role is enough to use Organization settings > Members. When a task involves billing, an Owner or Primary Owner has to be the one who does it.